# Team or Enterprise: what changes in a nonprofit's Claude policy text

A nonprofit adapting Claude Academy's example AI use policy writes mostly the same text on either plan. Two passages depend on the plan.

| Topic | Team | Enterprise |
|---|---|---|
| Used to train AI models | Not by default | Not by default |
| Visible to colleagues | By default, only if shared | By default, only if shared |
| Export of all conversations | Primary Owner | Primary Owner |
| Compliance API clause in the policy | Left out | Included |
| HIPAA-ready version of Claude | Not available | Available |

**Shared ground.** The first three rows come from the data-handling section, whose defaults rest on Anthropic's commercial terms. On both plans, that section also tells staff that Anthropic may process conversations and files for internal processes such as safety-related review, product support or incident response, and it links to Anthropic's Data Processing Addendum.

**First difference: who can reach conversations.** An Enterprise organization discloses that its compliance tools can access conversations through the Compliance API. This is in addition to the export available to the Primary Owner, the single role per organization that can run an organization-wide data export.

**Second difference: client health details.** Client-identifying information (names, service history, assessments, case notes, anything about minors) is ask-first on both plans, meaning staff consult the policy owner before starting. The policy owner also makes a one-time ruling on whether client names are ask-first or off-limits, since being known as a client is sensitive for some programs. Health and disability details stay out unless the organization has the HIPAA-ready version of Claude, and immigration status follows the same rule. Being on Enterprise is not enough; the organization must actually have that configuration.

Anthropic can't determine whether HIPAA applies to an organization, so that question goes to legal counsel or a compliance lead.